**Unblocking an `rm -rf` whose target Claude Code can't resolve**

When a recursive forced delete points at a shell variable with no assignment visible in the conversation, or at a glob rooted there, its target is unknown to the reviewer. That is why `rm -rf "$VAR"` and `Remove-Item -Recurse -Force $dir` get stopped in Claude Code's auto mode. Either state the exact path being deleted, or have Claude write the resolved literal path into the command. Deletes with a resolvable target aren't affected. Note that `rm -rf "$VAR"/*`, with the glob directly beneath the variable, counts as a critical path. The reviewer here is the auto mode classifier model.